**Q: We run self-hosted Claude Managed Agents on `vertex`. I figured reasoning from earlier turns is preserved the same way on every provider. Is it?**

No. The server can send a model's earlier thinking back with each call so that the model keeps its reasoning, and the setting for this is `inference.thinking_binding` (`CMA_INFERENCE__THINKING_BINDING`). It makes the server send the `thinking.block_binding` field and the `thinking-binding-controls-2026-08-01` beta. The setting is available only with `anthropic`, with `bedrock`, and with `gateway` when `format` is `anthropic-messages`.

That leaves out `vertex`, `foundry`, and gateways that use other formats. Wherever the setting is unavailable or turned off, models that omit thinking text by default lose their earlier reasoning. No error reports the loss.